Listing cameras in the Zoom Video SDK for Linux is done with `getCameraList()`, whose return type is `IVideoSDKVector<IZoomVideoSDKCameraDevice*>*`. The same object turns video on and off through `startVideo()` and `stopVideo()`, and rotates it with a call such as `rotateMyVideo(90)`. That object, in the Zoom plugin's Linux guide (anthropics/knowledge-work-plugins), is the `IZoomVideoSDKVideoHelper` fetched from the SDK object `video_sdk_obj`:

```cpp
IZoomVideoSDKVideoHelper* video = video_sdk_obj->getVideoHelper();
IVideoSDKVector<IZoomVideoSDKCameraDevice*>* cameras = video->getCameraList();
```